**Q: How long do ads and client communications have to be kept, and where, per the Claude for Financial Advisors checklist?**

A: Five years, counted from the end of the fiscal year of last use or dissemination. That is the retention period that the SEC compliance checklist in Anthropic's Claude for Financial Advisors plugin gives for Rule 204-2, the books and records rule. The records must be in an easily accessible place, and for the first 2 years they must be in an appropriate office of the adviser. The checklist is a snapshot of the rules as of July 2026 and says to verify against current SEC guidance for high-stakes reviews.